Identifying a client and negotiating features are different purposes in the Model Context Protocol (MCP), although a single field for all client metadata would reduce overhead in a per-request model. Identity and UI information lives in `clientInfo` (type `Implementation`), while feature negotiation uses `clientCapabilities` (type `ClientCapabilities`). Three options for the identity field were weighed: merging it into `ClientCapabilities`, leaving it as a distinct `_meta` field, or delivering it differently, for example solely through `subscriptions/listen`. SEP-2575 (created 2025-06-18) listed this as an open question; as a historical record, it yields to the current specification.